**Our Claude Enterprise account has Standard and Premium seats, and a colleague says Enterprise always bills every token on top of the seat. Is that true for us?**

Your colleague is describing usage-based Enterprise billing, in which the seat fee covers access and usage is charged separately. Your organization is on a different model. Seat-based Enterprise plans, the legacy ones with Standard and Premium seats, charge a flat monthly fee per seat, and that fee includes a usage allowance. This arrangement is temporary, though: seat-based plans are closed to new contracts, and yours will transition to the usage-based single Enterprise seat at its next contract renewal.